To see who a Zoom task is assigned to, the API is "Get assignees of a task", which the classic OAuth scope list in the Zoom plugin for Claude (Anthropic's knowledge-work-plugins repository) places under `tasks_assignee:read` and `tasks_assignee:read:admin`. Changing the assignees means adding them to a task or removing one from it, and those two APIs are listed under `tasks_assignee:write` and `tasks_assignee:write:admin`.